"Parallel tool use" is Claude Platform's term for parallel tool calls made by Claude, where the tools are ones made available for Claude to call. The behavior is switchable in both directions: a developer can enable parallel tool calls and can also disable them. Formatting those calls correctly belongs to the same topic, along with how they relate to message history.